The head of research at a consulting firm is asked to justify paying for a team of cooperating AI agents instead of one. She needs a number and wants to know exactly what it applies to.

Anthropic's guide "Building Effective AI Agents" cites internal Anthropic research on this. It showed that multi-agent systems, in which several specialized agents split a task and their results are combined, outperformed single-agent systems by 90.2%. The figure carries a condition: it refers to complex tasks requiring the pursuit of multiple independent directions simultaneously. She should present it as Anthropic's internal result for that kind of work. The same guide warns that multi-agent systems consume tokens rapidly and need tasks whose business value justifies the cost.